Porting a retention check for old Enterprise Frontier Safeguards (EFS) keys and buckets to C# or Go means renaming the fields it reads from a Google Cloud project's data controls (beta, on the Claude API). Both SDKs drop the underscore and capitalize each word:

| Purpose | API name | C# and Go |
|---|---|---|
| Old keys no longer used for new data | `retired_keys` | `RetiredKeys` |
| Old buckets no longer used for new data | `retired_buckets` | `RetiredBuckets` |
| Keep-until time | `expires_at` | `ExpiresAt` |